**`claude respawn <id>` for a gateway exported in the terminal**

`claude respawn <id>` restarts a Claude Code background session, and it fixes `No LLM gateway` (the session lacks your gateway `ANTHROPIC_BASE_URL`) when you exported the gateway in your terminal. Open a terminal with the gateway variables exported, `cd` to the folder the message names, and run the respawn command shown in the message. One condition applies: the gateway reaches the session only when the supervisor, the process hosting background sessions, was itself started from a shell that exported the same gateway. If it wasn't, restart the supervisor from that terminal and respawn again. Agent view is in research preview.